Nobody at the indoor climbing gym chain can edit the DNS records for the route-setting database; an outside IT firm runs them. The chain's developer still wants an agent to use the database's tools, which live on the private network.

Self-hosted Claude Managed Agents can reach this Model Context Protocol (MCP) server by its private IP address. The developer adds the address to `mcp.allowed_hostnames`, applies the change, and writes the address, not the name, into the agent's MCP server URL. The MCP server's certificate must include that address, so a certificate naming only the hostname has to be replaced. One check comes before listing it: any other allowed MCP server can redirect requests to a listed address, so the address should go on the allowlist only if those other servers are trusted.